A maintenance lead skims the daily report, sees no line about outstanding repairs, and concludes his crew is caught up. In fact the maintenance data could not be read. The "absent is not zero" guidance in Anthropic's Claude for Manufacturing plugin warns that an empty section reads as good news. A missing "open maintenance work orders" line reads as "no open maintenance," not as "we could not see it," so skills are told to say which one it is, every time. The same file notes that zero and absent are different facts and that most systems conflate them, leaving the skill to decide which is plausible. A part with genuinely zero production is possible, it says, but a field the customer never populated is far more common.